**Which skill produces the operations dashboard in Claude for Manufacturing, and what is it called?**

Only `morning-plant-pulse` publishes it; no other skill in the Claude for Manufacturing plugin does. The Operations dashboard has a fixed title that follows the pattern `<Site>: Operations Command Center`, so a site named Fairview gets `Fairview: Operations Command Center`. The dashboard lives in the Claude artifact store and is updated in place on later runs. The records it stores are called `pulse_days`, and their shape is defined in the plugin file `contracts/pulse-day-record.md`.